When a Claude Managed Agents session pauses at its budget cap, a client connected to the session stream needs no extra fetch to find out what the work finally cost, because the figure arrives on that stream. The same record shows up when listing the session's events. A client that watches only a child thread's own stream will not receive it. The event that delivers this cost is `session.usage`.